# Skill deny rules that name an alias or an unqualified name

`Skill(review)` as a Claude Code `deny` rule names an alias, and it also blocks the bundled `/code-review` skill through that skill's `/review` alias. `Skill(deploy)` names an unqualified skill, and it also blocks a nested skill listed under the qualified name `apps/web:deploy`. The second behavior depends on the version: before v2.1.260, Claude Code didn't block a nested skill listed under its qualified name when the deny rule gave only the unqualified name.